Could any maintainer of the Model Context Protocol (MCP) project put forward a change to its governance? That broader right was weighed and set aside because of the instability it could bring. The adopted approach reserves proposals for Lead Maintainers, which keeps governance steady while leaving room for it to evolve. The rule and its reasoning come from SEP-2085, titled "Governance Succession and Amendment Procedures," a Process SEP created 2025-12-05. Its Final status means it stands as a historical record of what was accepted.